Before writing instructions for a Slack channel that has guests, or attaching a bundle with instructions directly to it, assume that every person in the channel can see them. The reason is that Claude keeps following those instructions while guests are present, in replies the guests can read and answer. This is the case in Claude Tag's **New** version when the setting **How should Claude work in channels with guests** has the value **Channel only**.